**Fast mode for Opus 4.6 and the `speed` attribute**

Fast mode became available for Opus 4.6 in Claude Code 2.1.36, released on February 7, 2026. A related telemetry change followed in version 2.1.41 on February 13, 2026, which added a `speed` attribute to OTel events and trace spans. The attribute's purpose was to provide visibility into fast mode.